**I exported `ANTHROPIC_BASE_URL` to point Claude Code at our gateway, so the company is paying now, right? Then why did I just hit my claude.ai usage limit?**

The base URL by itself doesn't take your subscription out of the picture. With only `ANTHROPIC_BASE_URL` set, and neither a gateway credential nor company sign-in, Claude Code does send requests through the LLM gateway, but it authenticates them with your saved claude.ai login. That login's usage limits and billing therefore apply as usual.

Once a gateway credential variable or `apiKeyHelper` is active, requests carry that credential in place of the subscription login. The subscription's limits then don't apply to them, and the traffic is billed per token to whoever owns the credential that the gateway forwards.